# Choosing how many tokens the MCP Inspector should keep

The environment variable `MCP_INSPECTOR_PERSIST_TOKENS` limits which of the tokens acquired by the MCP Inspector are kept. It accepts three values.

**Pick `all` when you want to log in once and reuse the result.** This is the default, so leaving the variable unset has the same effect.

**Pick `access` when refresh tokens should not be kept.** Access tokens are still stored.

**Pick `none` when each run should authorize again**, for example while you are repeatedly testing a server's login flow.

```sh
export MCP_INSPECTOR_PERSIST_TOKENS=none
```

The choice reaches DPoP as well. DPoP is the optional, per-server mechanism for sender-constrained tokens, defined for MCP by an experimental extension, and it relies on a signing key. The Inspector stores and clears that key together with the tokens, and under `none` it does not persist the key. The `DPoP` request header is redacted in the Network log in the same way as `Authorization`.

**Where kept tokens go.** Access and refresh tokens are placed in the secret store, the OS keychain whenever one can be reached. Client secrets, private keys, registration access tokens, identity provider session tokens and the private half of the DPoP key are held there too.

**A setting that solves a different problem.** Relocating `oauth.json` moves non-secret state only: discovery metadata, PKCE verifiers, granted scope and public client ids, indexed by canonicalized server URL in an owner-only file. To relocate it, set `MCP_INSPECTOR_OAUTH_STATE_PATH`, which wins over `<MCP_STORAGE_DIR>/oauth.json`, which in turn wins over `~/.mcp-inspector/storage/oauth.json`. The web, CLI and TUI clients all follow that order.